**Q: What does my app need an MCP client to do when it's working with Claude? I want the minimum set of operations.**

There are two main tasks for a Model Context Protocol (MCP) client. The first is getting the list of tools that the MCP server offers, so that the application can send them to Claude; the client does this with a `ListToolsRequest`. The second is executing a tool when Claude requests it, which the client does with a `CallToolRequest`. The client receives a result for each request. In the custom Python client from the Claude Academy course "Building with the Claude API", these tasks are exposed to application code as two methods: `list_tools()` for discovering tools and `call_tool()` for running one.